# Refactoring notes: calls to replace when targeting self-hosted Claude Managed Agents

Most client code survives a move from hosted Claude Managed Agents to a self-hosted server, since the routes, event stream, and error format match and the SDK works with both. The edits concentrate in calls to features that the self-hosted server lacks. Search your client for these four.

| Your client does this | The self-hosted server responds | Rewrite it as |
| --- | --- | --- |
| Calls the Messages API, or another API outside Managed Agents | `404` error | A call through a second SDK client |
| Sends Dreams requests | `404` error | Nothing: delete the calls |
| Defines a session outcome | `400` error | A task description in a `user.message` event |
| Names `docx`, `pdf`, `pptx`, or `xlsx` as a skill | Refuses the agent | A custom skill |

**Two clients.** An application that both runs sessions and makes direct Messages API calls ends up with two SDK clients. One targets your server for Managed Agents. The other calls the Claude API or your inference provider for everything else.

**Outcomes become messages.** Take what the outcome definition said about the task and write it into a `user.message` event that you send to the session.

**Prebuilt skills become custom skills.** The four document skills are prebuilt on the hosted service only. Their source is at https://github.com/anthropics/skills. Upload the source of each one that you need as a custom skill, and use that custom skill in the agent.

Two prerequisites sit outside the code. Access to self-hosted Claude Managed Agents is requested through your Anthropic account team, and features such as web tools and fast mode also depend on which inference provider your server uses.